Workspaces that still show standard data retention after an admin accepted Anthropic's Platform Zero Data Retention terms can be explained by a missing prerequisite. On Claude Platform, acceptance alone leaves retention unchanged for an organization without Legacy ZDR (ZDR stands for zero data retention). The way forward is a conversation with the Anthropic account team about obtaining Legacy ZDR, and it belongs ahead of any work to split eligible end-customer traffic from other traffic.